`client.Organization.Workspaces.List`, in the Anthropic Go SDK (anthropic-sdk-go), lists the workspaces of an organization. Besides the context, its only argument is a query of type `anthropic.OrganizationWorkspaceListParams`. The method calls GET /v1/organizations/workspaces, and its result is `(*pagination.Page[anthropic.Workspace], error)`, a page whose items are `anthropic.Workspace` values.

```go
client.Organization.Workspaces.List(ctx context.Context, query anthropic.OrganizationWorkspaceListParams) (*pagination.Page[anthropic.Workspace], error)
```